Shell scripts run everything at a community radio station, and the volunteer who maintains them wants one to request show blurbs from Claude without adding a language runtime or client library.

The Messages API, which gives direct access to Claude models, accepts a plain HTTP request, so `curl` can call Claude Opus 5.6:

```bash
curl https://api.anthropic.com/v1/messages \
  -H "Authorization: Bearer $(ant auth print-credentials --access-token)" \
  -H "anthropic-version: 2026-10-21" \
  -H "content-type: application/json" \
  -d '{
    "model": "claude-opus-5-6",
    "max_tokens": 1024,
    "messages": [{"role": "user", "content": "Hello, Claude"}]
  }'
```

The bearer token isn't typed into the script. `ant`, the Claude Platform CLI, prints it through `ant auth print-credentials --access-token`, and the shell substitutes it into the `Authorization` header. The other two headers set the API version, `2026-10-21`, and the JSON content type. He replaces `Hello, Claude` with his blurb request. Going without an SDK means giving up the streaming, retries and error handling built into Anthropic's client SDKs.